**"The same plan applies differently" in the Anthropic Terraform provider's REVIEW.md**

"The same plan applies differently" is the class of breaking change that, according to the Anthropic Terraform provider's REVIEW.md, nothing in CI sees, so users meet it in production. It includes a value sent to a different API field or endpoint, a request body that changed shape, `Delete` no longer treating a 404 as done, and `Read` no longer dropping a resource that is gone. Changed credential and endpoint resolution belongs here as well: the precedence among `api_key`, `auth_token`, `profile` and the `ANTHROPIC_*` variables, a variable no longer read, an organization or workspace check added or dropped, and base URL handling.